Setup and teardown both happen outside the request loop when Anthropic's example runs the beta browser toolset by hand. The check on URLs for `navigate` is supplied once, when the example driver `MyBrowser` is built around `backend`, your own browser automation wrapper. In Python, one statement also arranges for the driver to be closed:

```python
with MyBrowser(backend, url_policy=url_policy) as browser:
    ...
```

TypeScript constructs the driver with `{ urlPolicy }`, wraps the loop in `try`, and runs `await browser.close()` in `finally`.